A per-user attachment of the Deny policy for long-term Amazon Bedrock bearer tokens (API keys that can call Claude) reaches only the tokens that belong to that one IAM user. This scope is narrow because of how the Amazon Bedrock console works: it creates a new IAM user for every long-term token. A token generated in the console later belongs to a user that the policy isn't attached to, so it is not blocked. A service control policy on an AWS Organizations member account covers new users as well.